The Slack × Claude Managed Agents quickstart, found at `managed-agents/slack` in anthropics/claude-quickstarts, has a setup order that matters. Slack verifies the Request URL the moment it is saved. The quickstart's server, started with `bun run dev`, therefore has to be up first. The guided setup, `claude "walk me through setting this up"`, takes the steps in the order that works.